**Foreground time limits for QuickDesign jobs**

Fifteen minutes for video and thirty minutes for upscales and batches are the default limits on how long the QuickDesign CLI blocks in the foreground. A different limit, expressed in milliseconds, is passed as `--timeout <ms>`. Foreground blocking suits a user who wants polling and downloading done by a single command, and it is switched on by adding `--wait -o ./out.mp4` to the job's command line.